**Q: We generate book-length reports in batch requests with the `output-300k-2026-03-24` header. I figure Claude Sonnet 5.6, being newer, handles that too?**

It doesn't. Extended batch output isn't available on Claude Sonnet 5.6, and the `output-300k-2026-03-24` beta header leaves its output limit where it is. Set `max_tokens` to 128,000 or lower in each batch request, and divide a longer report among several requests.

Don't treat successful batch creation as proof that your values are valid. The API creates the batch even when some requests ask for too much, and each request over the limit then ends with an `errored` result. This change matters when you migrate from Claude Sonnet 5.5, Claude Sonnet 5, Claude Sonnet 4.6, or Claude Haiku 5.5.